`client.beta.messages.batches` is the resource for Message Batches that use beta features in the Claude API Ruby SDK. It is used in place of `client.messages.batches` for those batches. The `betas:` argument is passed beside `requests:`, at the same level of the call.

```ruby
# betas: the betas to enable; requests: { custom_id:, params: } hashes
batch = client.beta.messages.batches.create(
  betas: betas,
  requests: requests
)
```